A machine learning engineer has added a plugin for sealing study plans and is about to test which parts of his system matter by removing them one at a time. He wonders what he has to say for the plugin's workflow to start.

The MethodSeal plugin, listed in the Claude marketplace, includes "experiment", a hashed/sealed experiment workflow framework. Its description says to auto-invoke it when the operator, the person making the request, asks for certain things. The listed requests include "start an experiment", "pre-register", "design an experiment", "seal the pre-reg" and "run the eval/ablation", among others.

For his situation, asking to "run the eval/ablation" is one of the listed triggers. Earlier in a project, "design an experiment" or "pre-register" would be the matching requests, and "seal the pre-reg" fits the moment when he wants the plan sealed.